After registering a self-hosted Claude Managed Agents server as an OAuth client, you hold a client ID and a client secret for the token endpoint where it exchanges assertions for short-lived model gateway tokens (`inference.credentials.supplier: oauth_exchange`). Save the secret in a file and put that file's path in `inference.credentials.exchange.auth.secret_file`. Put the ID in `inference.credentials.exchange.client_id`, which is mandatory as soon as `exchange.auth` is used. Then choose the authentication method in `inference.credentials.exchange.auth.type`: for a client secret, that is `client_secret_post` or `client_secret_basic`.